**I want to tag beta data in my pipeline. Which `product_surface` values from Claude's Compliance API session endpoints get the tag?**

`product_surface` identifies the product behind each session, and these values have beta coverage, shown as a Python set:

```python
BETA_SURFACES = {
    "claude_science",
    "claude_in_chrome",
    "claude_tag",
    "claude_projects",
    "office_agents/google_docs",
    "office_agents/google_sheets",
    "office_agents/google_slides",
}
```

`claude_science` is the Claude Science desktop app, and the last three are the Google add-ins. Coverage is stable for three products: Cowork (local and remote), Claude Code, and Claude for Microsoft 365. A bare `office_agents` value can come from Microsoft 365 or the Google add-ins, so it needs separate handling. The endpoints are for Claude Enterprise organizations only.